An operations lead at a comic-script studio is writing a launch runbook for the colleague who will open their panel-writing app to customers. The app uses Linked billing, the Claude Platform OAuth beta feature that charges a linked customer's organization for requests billed to it.

The runbook should treat three screens as conditional, since the Claude Console's publish dialog may show any of them after the first **Submit for review** click:

1. **Prove your domain:** add the supplied TXT record where the domain's DNS is managed, click **Check**, and click **Continue** once the domain reads **Proven**.
2. **Include your connectors:** this submits connectors along with the app's review, so read the rules for that before selecting any.
3. A terms checkbox: select it. The dialog says "Linked Billing Terms", meaning the Linked Billing Beta Terms.

A second click on **Submit for review** finishes the submission.